`client.beta()` is the entry point to most beta Claude API features in the Anthropic Java SDK. Beta features are made available ahead of general release to collect early feedback and test new functionality. A specific feature is switched on by adding its beta header through `.addBeta()` on the message parameters builder. For example, this builder call adds the header for context editing:

```java
.addBeta(AnthropicBeta.CONTEXT_MANAGEMENT_2025_06_27)
```

The built parameters are then passed to `client.beta().messages().create(...)`.